**Create a branch after checking out `FETCH_HEAD`**

Fetching from a URL and checking out `FETCH_HEAD` can leave you on a detached HEAD in a checkout that contains no branches and no other refs. Ask Claude Code for a cloud review there and it declines, recommending that you make a branch before trying. The refusal comes from ultrareview, the multi-agent review in research preview that `/code-review ultra` starts, and it applies to any checkout lacking refs.